"How Anthropic's finance team uses Claude to shape the narrative behind the numbers" is an article that Anthropic published on May 22, 2026. Its author is Alice Fong, who works on Anthropic's corporate finance and strategy team. Fong describes using Claude to maintain a single coherent financial narrative for the company's CFO and board, and she says this frees up 10 to 20 hours a week for higher-impact work.